**Q: After an Anthropic marketer runs a draft through the Claude self-check, I assume the lawyer gets to see what was flagged instead of starting cold. Is that right?**

Yes. When content checked with Anthropic's Marketing Material Self-Review Tool is submitted for formal legal review, it is triaged to the right lawyer with the pre-flagged issues attached. Those are the issues Claude raised during the marketer's own check, such as publicity rights concerns, overstated claims, or statistical accuracy problems. The reviewing lawyer therefore receives the content and the earlier flags together, according to Anthropic's guide "How Anthropic's Legal team uses Claude."